A freelancer builds the participant app for an online language school. Learners never create or manage anything; once the teacher has sorted them into groups, each learner's Windows client should simply move into the group it was given.

The participant side of the breakout room workflow in the partner-built Zoom plugin for Claude, written for the Zoom Windows Meeting SDK, is one small handler:

```cpp
void OnAttendeeRoleReceived(IBOAttendee* attendee) {
    // As a participant, join your assigned room
    JoinMyBreakoutRoom(attendee);
}
```

It runs once the Attendee role is received. That role, exposed through the `IBOAttendee` interface, lets a user join the assigned breakout room and request help from the admin. The helper `JoinMyBreakoutRoom(attendee)` reports an error if the pointer is null, reads the assigned room name with `attendee->GetBoName()`, and joins with `attendee->JoinBo()`, which returns a `bool` for success. No room ID is passed to it.